Matching Claude rate limit entries from two organizations by their top-level `id` fails, because each organization has a different value. Matching by the `models` list is also unreliable, since Anthropic can move a model from one rate limit group to another. The Rate Limits API offers one field that stays constant over time, across organizations and on workspace overrides: the `id` nested in `group`, which also suits lookups in an internal catalog.